Knowing what a scientific dataset holds before downloading it takes a look at its description and its origin. For data on Synapse, Claude users can get both, in the form of detailed metadata and provenance, and can also navigate the project hierarchies in which the data sits. These abilities come from Synapse.org, a plugin in the Claude marketplace.